**Check runs and the shared GitHub Actions app in pr-review-crew**

A check run on GitHub can be created or edited only by an app, never by a person. That protection is weaker than it sounds for `review-crew / people`, the approval-counting check in Anthropic's pr-review-crew quickstart, because all workflows in a repository run as one GitHub Actions app. According to the quickstart's CI README, anyone able to push a branch can add a workflow that sets this check on any pull request, and a fork's workflow runs can set it on the fork's own commits.